**Stop commands for a tunnel stack: the permitted moment**

The stop commands for a compromised Claude Enterprise MCP tunnel stack cut open calls, and they have one correct moment: as soon as the Owner has archived the tunnel. Running them earlier is unsafe, because with the organization's stack down, an attacker's tunnel client could be the only one connected. Once the archive is done, the engineer runs them immediately and accepts the interrupted calls.